Directory names stay out of the file name when a Go program uploads a file from disk to the Claude API without wrapping it. A file opened from `/home/dev/exports/orders.json` is sent as `orders.json`, because the Anthropic Go SDK keeps only what follows the final `/` in the path. The path comes from the `Name()` method of the value that `os.Open()` returns, which the SDK reads when that value is given directly as the `io.Reader` upload parameter. A different name can be set with the `anthropic.File()` helper.